Noor's working folder in a private repository holds a finished feature, a scratch file called `notes.txt`, and two experimental commits she hasn't pushed. Only the feature belongs in the pull request.

Claude Code's `/ship` command, which opens a pull request and has Claude review it, can commit all uncommitted changes, new files included, and push unpushed commits. Noor therefore tidies up in her shell before typing it:

```bash
git status
git stash push -u -- notes.txt
```

She repeats `git stash push -u -- <file>` for each file that should stay out, and moves the commits that aren't ready to another branch.

`/ship` then starts a watch, in which Claude keeps checking the pull request and pushes fixes. After the watch ends, she brings each stashed file back:

```bash
git stash pop
```